`completed` has two readings as a `status` value on `org_security_control_attestation_updated` activities in the Activity Feed of Anthropic's Compliance API. It stands for a Security posture attestation with the value Completed. For an information-only control, it also stands for the value Reviewed. The activity does not record whether a control is automatic, manual, or information-only, so it does not indicate which reading applies.